Canto's RevOps (revenue operations) team runs 15 Claude-powered agents in Slack. The agents pick up Salesforce requests, debate the right solution, and build it, with human approval at each stage. They also write what they learn back to shared documentation, and CEO Wain Kellum said in Anthropic's customer story on the digital asset management company that this means each ticket makes the next one faster.